**Script-relative plugin paths in the Python Agent SDK**

*So I've got `agent.py` and right next to it a `plugins` folder containing `my-plugin`. I like pathlib. What's the tidy way to hand that location to the Claude Agent SDK in Python?*

Start from `Path(__file__).parent`, join the folder names, and convert the result to a string when you put it in `ClaudeAgentOptions`:

```python
from pathlib import Path

from claude_agent_sdk import ClaudeAgentOptions

plugin_path = Path(__file__).parent / "plugins" / "my-plugin"

options = ClaudeAgentOptions(
    plugins=[{"type": "local", "path": str(plugin_path)}]
)
```

`str(plugin_path)` supplies the `path` value as text, and `"local"` is the only `type` the SDK accepts. Pass `options` to `query()` to start the session with the plugin loaded. Make sure `my-plugin` is the plugin's root, meaning the parent of `skills/`, `agents/`, `hooks/`, `commands/` or `.claude-plugin/`.